**Q: Open deal vs. upcoming renewal in the Common Room weekly brief: same prep or different?**

The depth is the same and the emphasis differs. In the partner-built Common Room plugin, the briefing guide for the weekly-prep-brief skill calls for Full research, its deepest level, in both cases. For an active opportunity, meaning an open deal, Claude is told to put the emphasis on deal signals. For a renewal within 90 days, the emphasis goes on risk and health signals. The 90-day window is the condition for that renewal row of the depth table. A separate, shorter window of 30 days determines whether a renewal is also flagged prominently at the top of the brief.